**Q: I'm new to this. The Zoom plugin for Claude keeps mentioning "MCP". What is it, and what does Zoom have to do with it?**

MCP stands for Model Context Protocol. The Zoom plugin, a partner-built Claude plugin in the anthropics/knowledge-work-plugins GitHub repository, describes it as standardizing how AI systems connect to external tools and data sources.

Zoom's part is on the server side. Zoom exposes hosted MCP surfaces, which clients can discover and call over MCP. The plugin's zoom-mcp skill describes two of these hosted surfaces: Zoom MCP, centered on work such as meeting search and recording retrieval, and Whiteboard MCP, which the plugin covers in a separate skill.